A local MCP server in a Claude plugin is a command that the app starts, and `.mcpb` bundles count as this type. Support differs by surface: Claude Code loads it, Cowork loads it only when the Cowork session runs on your computer, and chat ignores it. On the web, the plugin's page either marks the server **Runs in each session** or lists it apart from the plugin's other connectors.